To learn how a Claude API evaluation suite really scores outputs or measures cost and latency, a reviewer reads the things that determine its behavior instead of the description written about it. That means going to the code, the configuration and the case data directly and setting the README aside as evidence. Working from those three artifacts is a standing instruction of the eval health audit, and it applies to each check in turn.